**Q: Can Claude Code run without constantly asking me, but with something still checking what it does?**

Yes, that describes the `auto` permission mode. Claude Code runs without routine prompts in this mode, and a background classifier takes over the review you would otherwise do. Before actions such as shell commands and network requests run, the classifier checks that they align with what you asked for.

This differs from `bypassPermissions`, which skips permission prompts and should be used only in isolated environments like containers or VMs. It also differs from `dontAsk`, which auto-denies calls that would have prompted you. When auto mode is available to your session, the `/permissions` dialog includes an **Auto mode** tab where you can view the classifier rules.